**Keeping isolated work out of the shared checkout in Claude Code**

When a Claude Code session or subagent is isolated in a worktree, its writes and its commands' working directories must not reach the shared (main) checkout. Claude Code follows symlinks to the real location before deciding, as of v2.1.217, and blocks the operation when that resolution fails so nothing lands in the shared checkout. Interactive and background sessions are both covered. The mechanism that enforces this is the worktree-isolation guard.